# Triage checklist: which MCP tunnel procedure applies in Claude Enterprise?

Not every request to "set up the tunnel" calls for a full Docker Compose install with a new tunnel. Work through these questions before anyone creates anything.

1. **Is the target Kubernetes?** Set up the MCP tunnel with Helm. The Docker Compose route is for a Linux host, where an engineer runs the commands in bash or zsh while an Owner or Primary Owner does the claude.ai steps.

2. **Does a research preview tunnel already exist in claude.ai?** Open its page and look for any one of three signs: a **Beta** badge, **Beta token**, or the absence of a **Connect tokens** section. If you find one, read "Upgrading from research preview" first.

3. **Is a Docker Compose install already running, with only one more host wanted beside it?** Follow the "add a host" procedure, which copies the first host's files, in place of the full setup.

4. **Is this another install of a tunnel that already exists?** The Owner doesn't create a tunnel. They open the existing tunnel's page, create a new connect token, and name it for this install.

5. **None of the above?** The Owner creates a new tunnel and its tokens, and the engineer deploys the stack.

Cases 4 and 5 both involve a connect token. The Owner clicks **Create connect token** under **Connect tokens**, types a name, and chooses a lifetime under **Expires in**. The token is displayed a single time, so the Owner copies it then and records its expiry date. Naming a token for an install doesn't limit what it can receive: any tunnel client that connects with it can receive any request for the tunnel.